The agent ran, the briefing came out mediocre, and now Aisha, a backend engineer at a logistics firm, has several files open and no idea which one she is meant to edit to improve the result.

In the Chief of Staff breakout of Anthropic's agent-sdk-workshop repository, the workspace is `config.py`, and it has two things to change. The first is the component selection: which tools the agent has and which sub-agents, the helpers it can delegate to, are enabled. It starts with the `schedule`, `knowledge` and `memory` tools and the `summarizer` and `writer` sub-agents. The second is the system prompt, the agent's standing instructions, which is where most of the improvement comes from. Aisha edits one of the two in `config.py`, reruns `./workshop breakout chief-of-staff` from the repo root, and reads the new output.